Logins and teams go into a Claude Approvals policy file without an `@`. A local, meaning a name defined in a policy file, needs its definition in one of two places: the file that uses it, or a policy file above that one. These are the two points to correct when Claude Approvals, the GitHub check that shows whose approval a pull request still needs, refuses the file with a message opening "no local has this name".